Recents is a sidebar list in the new look in Claude, the beta layout for the web and Claude Desktop rolling out gradually on Free, Pro, Max and Ultra plans. It shows chats from the last day, or your most recent chats. Clicking "Show all" opens the rest in Library. To widen the list, hover over Recents and click the filter icon, which offers the last week or "All chats."